**The last step of a gateway certificate renewal**

New certificate authority and gateway key material has been applied to a Kubernetes cluster that runs self-hosted Claude Managed Agents, and one job remains. Two components must restart, and they sit in different namespaces. For the servers, run `kubectl -n cma-server rollout restart deployment -l anthropic.com/role=server`. For the egress gateway, the proxy between sandboxes and the internet, run `kubectl -n cma rollout restart deployment/cma-egress`.